**Which Claude models let me change `effort` mid-conversation and keep the prompt cache?**

On the Claude API, the cache-preserving form works on Claude Fable 5.2, Claude Mythos 5.2, Claude Fable 5.1, Claude Mythos 5.1, Claude Opus 5.6, Claude Opus 5.5, Claude Opus 5, Claude Sonnet 5.6, Claude Sonnet 5.5 and Claude Haiku 5.5 (thinking on only). It is in beta behind `mid-conversation-output-config-2026-07-01`.

Leave the top-level setting alone and append a system message inside `messages[]`, after the cached prefix, with your effort value in place of the dots:

```
{"role": "system", "content": [], "output_config": {"effort": ...}}
```

Changing top-level `effort` always invalidates the messages cache, which is the loss this form avoids.